**System, Light, and Dark in the Claude Console**

System, Light, and Dark are the three values a user can choose between when deciding on a color scheme for the Claude Console. All of them appear together on the general settings page, platform.claude.com/settings/general, after login to a Console account. The setting that groups these three color mode choices is named Appearance.